An operations engineer at a ticketing company lives with traffic that arrives in bursts. He doubts that an AI feature can hold up when a huge share of the year's users show up within a few days, and he wants a comparable case.

Tax filing follows that pattern, because the days when people file are concentrated. Anthropic's case study on Intuit says Claude scaled to meet the demand, serving millions of TurboTax customers during peak tax season. It describes that scaling as a necessity given how filing days cluster.

The case study also states that Intuit could depend on Claude's safety, security and reliability to deliver optimal performance to its end customers. Intuit integrated Claude via Amazon Bedrock into its AI financial assistant, Intuit Assist for TurboTax.